Retirement dates for the latest Claude models are Anthropic's commitment for the platforms it operates:

- Claude Fable 5.2: not sooner than November 9, 2027
- Claude Opus 5.6: not sooner than December 21, 2027
- Claude Sonnet 5.6: not sooner than December 21, 2027
- Claude Haiku 5.5: not sooner than October 7, 2027

Partner-operated platforms, such as Amazon Bedrock and Claude Models on Google Cloud (Google managed), set their own lifecycle dates.